**Q: My sandbox has wide spreadsheets and several panes. Can Claude's computer use tool scroll sideways, and can it pick which spot to scroll at?**

It can do both. The `scroll` member of `computer_toolset_20260801` takes a `scroll_direction` of `"up"`, `"down"`, `"left"` or `"right"`, plus a `scroll_amount` measured in scroll-wheel clicks. An optional `coordinate` says where to scroll, and without it you scroll at the current cursor position. An optional `text` lists modifier keys to hold during the scroll. This call scrolls right by five wheel clicks at a chosen point:

```json
{
  "type": "tool_use",
  "id": "toolu_01Yc5h8UmZ2xNv4qA7bP9fRd",
  "name": "scroll",
  "toolset_name": "computer",
  "input": {
    "coordinate": [700, 450],
    "scroll_direction": "right",
    "scroll_amount": 5
  }
}
```